**Got "input_required" from an MCP server but nothing to answer. Malformed?**

*The result had a `requestState` string and no `inputRequests` at all. Protocol version is 2026-07-28.*

That result is valid. In the Model Context Protocol 2026-07-28 schema, an `InputRequiredResult` needs at least one of `inputRequests` (the map of requests for the client to fulfill) or `requestState`, so a state-only result meets the rule. The schema presents this form as a load-shedding example:

```json
{
  "resultType": "input_required",
  "requestState": "eyJwcm9ncmVzcyI6IjUwJSIsInN0YXRlIjoicHJvY2Vzc2luZyJ9"
}
```

Your parser should accept this shape. The invalid case is an `InputRequiredResult` that has neither field.